**Observing a Claude Managed Agents session from the client**

Token counts for individual model requests arrive as `model_usage` with `span.model_request_start`/`_end`, and outcome evaluation is traced by `span.outcome_evaluation_start`/`_ongoing`/`_end`. To follow the agent's activity, watch `agent.message` and `agent.thinking`, tool traffic in `agent.tool_use`/`agent.tool_result`, `agent.mcp_tool_use`/`agent.mcp_tool_result` and `agent.custom_tool_use`, automatic context compaction in `agent.thread_context_compacted`, and multiagent exchanges in `agent.thread_message_received`/`agent.thread_message_sent`. A client receives all of these rather than sending them. Claude Managed Agents groups the first set as span events, meant for observability, and the second set as agent events.